**Q: Fast mode started erroring on Claude Opus 4.7. Was the whole model retired? What are my options?**

A: Only fast mode was removed, on July 24, 2026. Claude Opus 4.7 itself remained available at standard speed. Requests to `claude-opus-4-7` with `speed: "fast"` return an error, and they do not fall back to standard speed the way such requests do on Claude Opus 4.6. That leaves two fixes. To stay on Claude Opus 4.7, remove `speed: "fast"` from your requests and run at standard speed. To keep using fast mode, the migration targets named with the change were Claude Opus 5 and Claude Opus 4.8.